**Q: Who's behind the Answering Service Care plugin for Claude? I assumed Anthropic built it since it shows up on claude.com.**

That assumption is mistaken. Answering Service Care is a plugin listed in the Claude plugin marketplace on claude.com, but the listing names its maker as the company Answering Service Care, which shares its name with the plugin. The credit on the listing reads "Made by Answering Service Care," and it sits next to a "View source" link for the plugin's source. So the marketplace is where the plugin appears, while the company Answering Service Care is the party that made it.